**Q: So I'm building a little Jira Cloud helper with an "assign to" dropdown, and I'd also love @-mention suggestions as people type. Are there endpoints made for that?**

There are, and the `jira-api` skill's endpoint reference in Anthropic's anthropics/claude-tag-plugins repository lists four relevant ones.

For the dropdown, `GET /rest/api/3/user/assignable/search` returns users who can be assigned. It takes `query` plus either `project` or `issueKey`. When several projects are involved, use `GET /rest/api/3/user/assignable/multiProjectSearch`, which takes `query` and `projectKeys`.

For mentions, `GET /rest/api/3/user/picker` is the typeahead for @-mentions and takes `query`. If your suggestions should include groups alongside individual people, `GET /rest/api/3/groupuserpicker` returns users and groups, and it also takes `query`.